The Enterprise tier is the middle of the three capability tiers in Anthropic's guide "Zero Trust for AI Agents," and the guide says it is where most organizations should aim. It takes the controls of the entry-level Foundation tier and adds the depth needed for larger teams, multiple agentic deployments, and environments where a single compromise carries meaningful business impact. For an organization operating at any significant scale, Enterprise is the target maturity level.